**Creating and listing organization telemetry destinations**

*Q: Hi! I'm pretty new to the Anthropic TypeScript SDK. My team wants a script that adds a telemetry destination for our organization and then shows which ones exist. Where do I start?*

A: Start with `client.beta.organization.telemetryDestinations`, a beta resource. Its `create` method adds a destination and its `list` method retrieves the existing ones:

```ts
const destination = await client.beta.organization.telemetryDestinations.create({ ...params });
const destinations = await client.beta.organization.telemetryDestinations.list({ ...params });
```

Both target /v1/organizations/telemetry_destinations and differ in HTTP verb. `create` is a POST that returns a `BetaTelemetryDestination`, while `list` is a GET that returns a `BetaTelemetryDestinationsPageCursor`. Neither takes an ID, only the params object.